Async tools, the Anthropic feature that lets an application tell Claude a tool result is coming later so Claude can move on to other work, have a model requirement. When they launched on December 9, 2026, they were available on Claude Opus 4.8 and newer models.